Kling 3 Pro has a compact prompt skeleton in the QuickDesign skill for @quickdesign/cli. A prompt opens with a scene description, continues with action or motion verbs, and closes by naming the aspect ratio followed by the word "format." The skill notes that motion verbs are fine for Kling 3 Pro, unlike for Seedance.

```
<scene description>. <action / motion verbs OK here, unlike Seedance>.
<aspect ratio> format.
```